**Does the `jwks` setting on my Anthropic federation issuer depend on which Entra token version I use?**

It doesn't. The JWKS is the set of keys used to verify a token's signature, and Microsoft Entra's two issuer URLs share the same one: `https://sts.windows.net/<TENANT_ID>/` for v1.0 tokens and `https://login.microsoftonline.com/<TENANT_ID>/v2.0` for v2.0 tokens. Discovery mode therefore works in both cases, and this part of the issuer record stays identical:

```json
"jwks": { "type": "discovery" }
```

The field that does depend on the version is `issuer_url`. It has to match the token's `iss` claim exactly before the Claude API token exchange can succeed, so decode a sample token and copy that value.